A museum's digital lead must circulate a write-up of visitor research on the audio guide app. Her board likes to know the outline of a document in advance, so she needs the headings before the work is done.

If she runs the synthesize-research skill from the product-management plugin in Anthropic's anthropics/knowledge-work-plugins repository, the structure is set out ahead of time. The synthesis has these parts:

- Research Overview: methodology, research questions and timeframe.
- Key Findings.
- User Segments / Personas, if the research reveals distinct user segments.
- Opportunity Areas.
- Recommendations.
- Open Questions: what the research did not answer.

One heading is conditional. The part on segments and personas depends on the visitor research actually showing distinct groups, so she should not promise it to the board until the data has been read.